**XML tags in Claude prompts**

XML tags are labels in angle brackets, such as `<new_policy>`, that a developer adds to a prompt to show Claude what each part of it is. They help when a prompt sent through Claude Platform has several parts, for example a set of instructions and a document for Claude to read. With a descriptive tag around each piece of text, Claude can tell one part from another.